Three fields of `parameter_metadata.json`, as defined by the `sim_finalize` prompt of the Clinical Trial Forecast skill (anthropics/life-sciences), follow specific rules. `is_key` is true for the 8-15 parameters that move PTS, the model's probability of success, the most or that embody the main judgement calls. `evidence` lists 1-6 `{source, finding, citation}` objects taken from the `basis`/`sources` of `params.json`, with citation strings exactly as they appear there. `sensitivity` is PTS with the parameter at its 10th and 90th percentile, from the `results.json` tornado where available, else null.